**Do free Anthropic research credits cover my field?**

*A colleague told me Anthropic gives free API credits to any academic who asks. I study historical linguistics and would love to use Claude for my corpus work. Should I apply?*

Your colleague overstated it. Anthropic's External Researcher Access Program provides free API credits only for AI safety and alignment topics that Anthropic considers high priority. At this time it does not extend free credits to other fields of research, so a historical linguistics project falls outside its scope. The reason is sustainability: the program is free and high-volume, and Anthropic is currently concentrating its resources on those specific areas. You can still use the API for your research by purchasing credits.